**We use Claude on Google Cloud, the Anthropic managed option. How would I download the results of a Message Batch from the command line?**

Make a GET request to `claude.googleapis.com`, with your project, workspace and batch ID in the path:

```bash
curl https://claude.googleapis.com/v1/projects/$ANTHROPIC_GOOGLE_CLOUD_PROJECT/locations/global/workspaces/$ANTHROPIC_GOOGLE_CLOUD_WORKSPACE_ID/invoke/v1/messages/batches/$MESSAGE_BATCH_ID/results \
    -H 'anthropic-version: 2026-10-21' \
    -H "Authorization: Bearer $(gcloud auth application-default print-access-token)"
```

The path names the project, the `global` location and the workspace. After `/invoke` comes the usual endpoint path, `/v1/messages/batches/{message_batch_id}/results`. The bearer token is produced inline by the `gcloud` command. You receive a streamed `.jsonl` file where each line is the result of one request. Order isn't guaranteed, so pair each result with its request through the `custom_id` field.